Car dealerships pay for a trade-in description writer that Lucía builds in Python on Claude in Amazon Bedrock (`bedrock-mantle`). She wants each generated listing recorded against the dealership that requested it.

A user profile represents an end customer, and sending its ID attributes the request to that customer. Lucía imports `AnthropicBedrockMantle` from the latest `anthropic` SDK, gives it a region, and adds one argument to the call:

```python
from anthropic import AnthropicBedrockMantle

client = AnthropicBedrockMantle(aws_region="us-east-1")

message = client.messages.create(
    model="anthropic.claude-opus-5-5",
    max_tokens=1024,
    messages=[{"role": "user", "content": "Describe a 2019 hatchback, one owner."}],
    user_profile_id="uprof_011CZkZCu8hGbp5mYRQgUmz9",
)

print(message)
```

The client moves `user_profile_id` into the request body, which matters because Bedrock doesn't read the `anthropic-user-profile-id` header. Her AWS account must first be linked to the Anthropic organization that creates the user profiles.